Users who want a change in Claude Code's behavior do not have to write the code themselves: they can ask Claude Code to write it. The result is a mod, a small TypeScript function that runs before, after, or instead of an action such as a tool call. Anthropic says that Claude Code is able to install the mod and hot reload it within the user's session.